A scheduled review in Claude Tag repeats the same document check on a timetable, so nobody has to request it each time. You set it up with a Slack message that states when to run, where to look, and what to check against:

```text
@Claude every Monday at 9am Pacific, check the shared folder for documents added in the past week, review each against the review checklist, and post the findings here.
```

Claude Tag schedules run in UTC, so include the timezone in the message, as "Pacific" does here.